**I read that failed commands could come back with exit code 0 under srt on Linux. We use the default bash shell, so I think we were never exposed. Correct?**

Correct. In Anthropic Sandbox Runtime (`srt`), bash (the default) and dash were not affected. The problem occurred on Linux when `binShell` was zsh and the wrap restricted the network. Up to v0.0.77, a failing command could report exit status 0 in that setup, because the wrapper's cleanup trap ended with a bare `exit`, and zsh resolves a bare `exit` there to the status of the trap's last command. From the first release after v0.0.77, such a wrap reports the wrapped command's own exit status under zsh.